**Q: Do I have to use the SDK middleware or server-side fallback when Claude refuses something? I'd rather not add either.**

No. Claude Platform also supports handling it in your own application. A refusal is a request that the model declined. Your code detects that this happened, then sends the same request to a second model. Anthropic publishes a worked example of this pattern, "Retrying a refused request on another model."

Check `speed` before resending. If the original request set `speed: "fast"`, delete that field so the retry runs at standard speed. Keep it only if you have fast mode on the second model, and include any beta that fast mode needs there.